**Settings that a fallback model doesn't accept**

A Claude request that was refused may have used settings that the model chosen for the retry doesn't take. The token from the refusal is still usable: delete the offending fields and send the retry again with that token unchanged. The API names what to delete in a 400 error from the fallback credit beta (`fallback-credit-2026-07-01`), with the list standing in place of `{fields}`:

```text
fallback_credit_token: {fields} must be omitted from the retry to redeem the token
```